Several products at an education company share one routine that decides what to do when a Claude response stops early. The newest product, a curriculum writer, turns on a beta that the others don't use, and a reviewer asks whether the shared routine still applies.

All of them run on message threads, a Claude API beta (header `message-threads-2026-08-12`) that sends only new messages each turn. The routine implements the standard recovery for `stop_reason: "pause_turn"`: a continue request from the paused response's `id` with `"messages": []`.

The curriculum writer enables Resumable Messages, also in beta. For such requests, other steps apply after three kinds of stop: `max_tokens`, `server_timeout` and `pause_turn`. The empty-list resume can't be assumed there. The routine should check whether the request enabled Resumable Messages and, if so, follow the message threads guidance that Anthropic gives for using Resumable Messages with other features.